The proxy in the MCP tunnel stack (MCP tunnels are in research preview on Claude Platform) listens on plain WebSocket. TLS travels inside that stream, an arrangement called inner TLS, and it uses the server certificate. In a manual deployment of the Anthropic Helm chart, version 2.1.0, the operator generates this certificate. Its subject alternative name (SAN) must include the wildcard `*.<tunnel-domain>`, where `<tunnel-domain>` is the domain shown on the tunnel's detail page in the Claude Console.